A personal-injury lawyer who practices alone keeps filing deadlines on a wall calendar and partly in his head. He is a little embarrassed to admit it when setting up Anthropic's litigation-legal plugin from the claude-for-legal repository.

The `/cold-start-interview` skill, which builds the plugin's practice profile, asks solo practitioners directly how they track statute of limitations (SOL) cutoffs across the caseload. It lists calendar, case-management software, a paper docket and memory as possible answers and asks for "whatever's real," so the wall calendar is the answer to give. The skill treats SOL tracking as the solo equivalent of the in-house "materiality / reserve trigger," and it gives its reason in its own words: "missing a SOL is the failure mode that ends a solo career." The question comes in Section S3, Office management and landscape.